**Q: Adding a certificate to a tunnel, and listing the ones it has. Anthropic TypeScript SDK. Which calls?**

Use the `certificates` subresource of the beta Tunnels resource. For both of these calls, the first argument is the tunnel's ID.

```ts
const cert = await client.beta.tunnels.certificates.create(tunnelID, { ...params });
const certs = await client.beta.tunnels.certificates.list(tunnelID, { ...params });
```

The two methods share the path /v1/tunnels/{tunnel_id}/certificates and differ in HTTP method. `create` is a POST and returns a `BetaTunnelCertificate`, the type for one certificate. `list` is a GET and returns a `BetaTunnelCertificatesPageCursor`.